A backend developer is chasing an intermittent fault that could lie in a recent release, a Kafka pipeline or a downstream service. He wants to know which angles Claude can examine in his New Relic data. The New Relic connector for Claude lists ten analysis tools, all named with the `analyze_` prefix:

```
analyze_deployment_impact
analyze_entity_logs
analyze_errors
analyze_github_newrelic_gaps
analyze_golden_metrics
analyze_kafka_metrics
analyze_service_dependencies
analyze_threads
analyze_trace_anomaly
analyze_transactions
```

Going by the names, his three suspects line up with `analyze_deployment_impact`, `analyze_kafka_metrics` and `analyze_service_dependencies`. Others in the set address errors, entity logs, threads, trace anomalies, transactions and golden metrics. Before relying on analysis, he should note that the connector's AI analysis tools require the Advanced Compute add-on.